**I always assumed the Claude Opus 4.8 system card was purely safety test results, tucked somewhere in the API docs. Is that right?**

That's off on two counts. On content, the Claude Opus 4.8 system card does present safety evaluations, but it also records the deployment decisions for the model. On location, it isn't part of the developer documentation at platform.claude.com. Anthropic publishes it on its main site, www.anthropic.com, at this address: https://www.anthropic.com/claude-opus-4-8-system-card.

The platform.claude.com documentation holds other reference material for Claude Opus 4.8, such as its model IDs, pricing, context window and lifecycle status. When the question is how the model was evaluated for safety or what was decided about deploying it, go to the system card on www.anthropic.com.